# Worked Example: Generating `code-quality-reviewer` with plugin-dev

The first worked example in the plugin-dev plugin's AI-Assisted Agent Generation Template produces a sample code review agent for a Claude Code plugin.

**The request.** The template's generation prompt has a placeholder, `[YOUR DESCRIPTION]`, for the agent requirements. With the example's request filled in, the message sent to Claude (with the agent-creation-system-prompt loaded) reads:

```
Create an agent configuration based on this request: "I need an agent that reviews code changes for quality issues, security vulnerabilities, and adherence to best practices. It should be called after code is written and provide specific feedback."

Return ONLY the JSON object, no other text.
```

**The file.** The example's JSON uses the identifier `code-quality-reviewer`, so the agent is saved as `agents/code-quality-reviewer.md`. Besides its name and description, its frontmatter contains these settings:

```markdown
model: inherit
color: blue
tools: ["Read", "Grep", "Glob"]
```

**When it runs.** The body lists two scenarios under "When to invoke". In the first, the assistant has just written or modified code, such as an authentication feature, and a review is run proactively before the task is declared done. In the second, the user explicitly asks for recent changes to be reviewed.

**What it reports.** The agent's instructions assign each issue a severity of critical, major or minor and ask for a structured review in six parts:

1. Summary (2-3 sentences)
2. Critical Issues (must fix)
3. Major Issues (should fix)
4. Minor Issues (nice to fix)
5. Positive observations
6. Overall assessment

All findings are to include file names and line numbers.